**What the reply shows about an unpaused Managed Agents deployment**

Unpausing a deployment through the beta Claude API yields, in Anthropic's example, a description of it that can be read in groups:

- Identity: `id` (`depl_...`), `type`, `name`, `description`, `metadata`
- What it binds: `agent`, `environment_id` (`env_...`), `vault_ids` (`vlt_...`), `initial_events`, `resources`, `schedule`
- State: `status`, `paused_reason`
- Timestamps: `created_at`, `updated_at`, `archived_at`
- Others: `async_tools`, `budget`

All of these are top-level fields of the `BetaManagedAgentsDeployment` object that Unpause Deployment returns.